**I was told retrying never helps with "already linked somewhere else" in the Verification Portal. Does that go for the Azure version of the message too?**

No. Anthropic's Verification Portal has two similar messages, and they're handled differently.

With "This account is already linked somewhere else", retrying is pointless, because an account can be linked in only one place at a time. Check whether another of your organizations holds the link, and ask your account team or Anthropic support to move it.

"Claude usage in this subscription is already linked somewhere else" appears after an Azure subscription is verified. Link it once more, and contact your account team if the message repeats. Skip that retry if your own customers use Claude through your product, and contact the account team instead.